Following a friend's tip, novelist Camille went looking for the place in Claude where reusable workflows are listed and found nothing on her Max plan. Her brother, whose employer has a Team plan, sees the list, but the entries are greyed out.

Both want skills, which give Claude specialized knowledge and workflows. Skills need the code execution environment to function, so either symptom may mean code execution is disabled.

On Free, Pro, Max, and Ultra plans, Camille enables code execution herself in Settings > Capabilities, then goes to Customize > Skills. On Team and Enterprise plans, the organization-level setting is in Organization settings > Plugins & skills, in the "Policy" tab, so her brother should check with his organization's Owner.